**Troubleshooting: the AI learning partner hands over answers**

*Applies to:* students who configured Claude or another AI assistant as a learning partner, as taught in the Claude Academy course AI Fluency for Students.

**Symptom.** You bring a homework-style problem, and the assistant replies with a complete solution instead of tutoring you.

**How to detect it.** The course advises a test after configuration: try a real example from your current coursework and see whether the AI keeps its tutoring role or slips into just giving answers.

**Check yourself too.** Two of the course's 4Ds (Delegation, Description, Discernment, Diligence) apply here. Discernment in a learning context is an honest evaluation of whether you are truly learning or merely along for the ride. If you read the solution and agreed with it without doing the reasoning, that evaluation is due.

**Fix.** The remedy falls under Description, which for a learner means steering the AI to be a tutor or coach and not an answer-giver. Compare your instructions with the five role requests that the course recommends, and add any that are missing:

1. Always start by understanding what I am trying to learn.
2. Ask me questions rather than giving direct answers.
3. Check my understanding before moving to new concepts.
4. Give me practice problems that build on what I am studying.
5. Point out connections to things I have learned before.

The second request addresses this symptom most directly.

**Afterward.** The course's testing step ends with two actions: adjust the instructions if needed, and save the configuration instructions as a conversation guide for future use. Save the adjusted wording, so that later study sessions use the corrected version.